**What a limit would have cost in lost answers**

Logs of past agent runs show the price of a hard limit before it goes live. Tally the runs that lasted longer than the planned number of seconds, look at the most model calls any task made, and count the calls whose output reached the token ceiling. Each hit stands for a task that would have finished with nothing for the user. This count is the step to take before choosing values for the stops on a Claude API agent: the timeout, the turn cap and `max_tokens`.